# The voice of an earnings preview

An earnings preview is written before a company reports its quarter, and it argues a position about what the results will show. The `earnings-preview-single` skill, one of the skills in the partner-built S&P Global plugin in Anthropic's `financial-services` GitHub repository, builds its writing guidelines around that purpose. It tells Claude, "This is an earnings preview, not a summary," and asks it to state what it expects, what matters and why. The writing should be opinionated, and data must back the opinions.

Precision supports the argument. The guidelines contrast "$52.4B revenue, up 5.2% y/y" with "strong revenue growth" and ask for the first kind of phrasing, a figure together with its year-over-year change. Valuation calls for a further step, comparison with peers. A price-to-earnings (P/E) ratio of 25x says nothing, the skill reasons, until the reader knows whether competitors trade at 20x or 35x.

Management's own words serve as supporting evidence. Claude is to take 3-4 key quotes from the most recent earnings call and weave them into the narrative as blockquotes. The report must not gather them beneath a "Key Management Quotes" heading.

Tone and length are fixed as well. The model is sell-side equity research, described as analytical, direct and data-driven. Emojis are banned everywhere in the report because it is a professional research document. The target is 4-5 printed pages, with bullets preferred to paragraphs wherever possible. Every sentence is expected to carry weight, and any part that feels long should be cut.